**Two designs on the whiteboard for our Sign in with Claude button: parameters in the link, or a server-side call first. Are both supported, and how do we pick?**

Both work in Sign in with Claude, which is a beta service. The first design places the request values, such as `scope`, `state`, `nonce` and the code challenge, in the authorization URL that the browser opens. The second is a pushed authorization request (PAR): your back end delivers those values to `auth.claude.com` and gets back a short-lived reference called `request_uri`.

Pick PAR if you want the values kept out of the browser, since the browser then carries only your client ID and that reference. One case calls for the URL: a desktop, CLI or mobile app that starts the sign-in for a confidential client doesn't hold the client assertion a PAR needs.